**Why does our upgrade ticket list two different Sonnet targets?**

*I just joined the team. The ticket sends some Claude API services to Sonnet 5.5 and one to Sonnet 5.6. Typo?*

It's probably deliberate, if that one service runs Claude Sonnet 4.5. On September 30, 2026, Anthropic notified developers of that model's upcoming retirement and named `claude-sonnet-5-6` as the replacement for `claude-sonnet-4-5-20250929`. The retirement, after which requests fail, took place on Anthropic-operated platforms on November 30, 2026. The earlier retired Sonnet generations have a different recommendation: Claude Sonnet 4, Claude Sonnet 3.7, both Claude Sonnet 3.5 versions and Claude Sonnet 3 all map to `claude-sonnet-5-5`. Check each service's current model ID against that split. For the Claude Sonnet 4.5 service, the Claude Sonnet 5.6 migration guide has the steps.